Callers of a custom TypeScript driver for Claude's browser toolset (beta) need a way to set options such as `urlPolicy`, while the driver supplies its own state report. Anthropic's example accepts every toolset option except `browserState`, defaults the parameter to `{}`, and spreads it into the base constructor. Python drivers get the same forwarding from `super().__init__(**options)`. The parameter's type is `Omit<BetaBrowserToolsetOptions, "browserState">`. Below, `Backend` and `buildReport` are your own code.

```typescript
constructor(
  private backend: Backend,
  options: Omit<BetaBrowserToolsetOptions, "browserState"> = {}
) {
  super({ ...options, browserState: () => buildReport(backend) });
}
```